**`fallbacks` on the Claude Messages API: string or array? I've seen both in code review.**

Both are valid in server-side fallback (beta, sent with `server-side-fallback-2026-07-01`), and they differ in who picks the model. The string `"default"` hands the choice to Anthropic: the refused request is retried on the model recommended for that refusal's category. If the category has no recommended model, the request stays refused.

The array form puts you in charge. It holds up to three model entries, which the API runs in order until one answers. Every entry must be among the requested model's permitted fallback models.

```python
fallbacks="default"

# or, on a claude-opus-5-5 request:
fallbacks=[{"model": "claude-opus-5"}, {"model": "claude-opus-4-8"}]
```